A backend developer at a ticketing startup has been generating thousands of unique booking IDs with a shell loop so that his MCP server sees different input on every test call. The MCP Inspector does this itself with placeholders, which are tokens in an argument value that a `--load` run fills in per call:

| Placeholder | Becomes |
| - | - |
| `{{seq}}` | The call's number in start order, from `1`. |
| `{{worker}}` | The index of the worker making the call, from `0`. |
| `{{uuid}}` | A fresh random UUID (v4). |
| `{{rand:<min>-<max>}}` | A random integer from `min` to `max`, inclusive. |

For a unique ID he can pass `--tool-arg id={{uuid}}`, or `--tool-arg id=user-{{seq}}` for numbered ones. A `{{rand:…}}` with reversed bounds, such as `{{rand:50-1}}`, or with out-of-range bounds exits `1` with `load_args_invalid` before anything connects.